About a minute after a turn finishes, the container that ran an agent's tools on the self-hosted Claude Managed Agents Compose stack exits. The session gets a new container with its following message. To see one on the Docker host, keep the chat open, ask the agent to run `hostname` with its bash tool, and list containers from another terminal during the reply. An empty list calls for repeating those steps. The listing filters on a label:

```bash
docker ps --filter label=cma-server.sandbox
```